**What are "workload authorization grants"? The name tells me nothing.**

They are a part of vaults in Claude Managed Agents, the feature that stores credentials for third-party services. A workload authorization grant lets an agent call an OAuth-protected MCP server as itself, meaning under the agent's own identity. Each grant is signed and short-lived, and the practical result is that you have no secret to store for that connection.

Reach for one when the MCP server is protected by OAuth and the caller should be the agent. If the session needs a particular user's credentials for a service, you register those in a vault and reference it by ID at session creation.